**The one-line-per-field prompt for Claude citations, part by part**

The one-line-per-field prompt obtains structured data from a citation-enabled document in the Claude API, with a citation for each extracted value. It lists the field names, sets the form "field: value", asks that the document be cited on every line, and restricts what follows the colon to the value alone.

```text
Extract these fields from the document: grass_color, sky_color.
Answer with one line per field in the form "field: value", and cite the document for each line. After the colon, write only the value, with no explanation or quotation.
```

Application code then parses the returned lines into structured data.